The `heartbeat` field on `tool_progress` messages (`SDKToolProgressMessage`) in the TypeScript Agent SDK marks a liveness signal. Claude Code sends a message with `heartbeat: true` every 30 seconds while a tool call runs in the main conversation, and each one carries the tool name and the elapsed seconds. That lets an app distinguish a long-running call from a stalled session. The field requires Agent SDK v0.3.214 or later. Tool calls inside a subagent produce no heartbeats, and before Claude Code v2.1.257 a foreground Agent tool call produced none either.

```typescript
if (message.type === "tool_progress" && message.heartbeat) {
  console.log(message.tool_name, message.elapsed_time_seconds);
}
```